**Sending PDFs, images and batches to Claude from a Google Cloud project**

An application that sends PDFs or images to Claude, works in several languages, or relies on citations and search results can do so with Google Cloud handling access and billing. The same holds for processing batches, counting tokens, using the Files API, and streaming messages, with fine-grained tool streaming included. Fast mode and data residency are supported too. All of these come with the Messages API and the Models API on the Anthropic-run offering named Claude Models on Google Cloud (Anthropic managed). Model support is given per feature, in each feature page's **Availability** section.